# Test plan: expected exceptions for Claude API clients in Java, PHP and Ruby

Three internal clients wrap the Anthropic SDKs. A stub server returns one HTTP status per test, and each test asserts the class that the SDK raises. The classes come from `com.anthropic.errors` (Java), `Anthropic\Core\Exceptions` (PHP) and `Anthropic::Errors` (Ruby).

| Stub status | Java | PHP | Ruby |
| --- | --- | --- | --- |
| 400 | `BadRequestException` | `BadRequestException` | `BadRequestError` |
| 401 | `UnauthorizedException` | `AuthenticationException` | `AuthenticationError` |
| 403 | `PermissionDeniedException` | `PermissionDeniedException` | `PermissionDeniedError` |
| 404 | `NotFoundException` | `NotFoundException` | `NotFoundError` |
| 409 | `ConflictException` | `ConflictException` | `ConflictError` |
| 413 | `ContentTooLargeException` | `ContentTooLargeException` | `ContentTooLargeError` |
| 422 | `UnprocessableEntityException` | `UnprocessableEntityException` | `UnprocessableEntityError` |
| 429 | `RateLimitException` | `RateLimitException` | `RateLimitError` |
| 504 | `GatewayTimeoutException` | `GatewayTimeoutException` | `GatewayTimeoutError` |
| 529 | `OverloadedException` | `OverloadedException` | `OverloadedError` |
| Any 5xx | `InternalServerException` | `InternalServerException` | `InternalServerError` |

The 401 row is the one place where Java and PHP use different names.

**Extra case 1: an error code.** The stub returns a 429 whose `error.details.error_code` is `enforced_spend_limit_reached`, as the Messages API does when the monthly spend cap is reached. Each code has its own class, located apart from the status classes. Expect `com.anthropic.models.EnforcedSpendLimitReachedException`, `Anthropic\EnforcedSpendLimitReachedException` and `Anthropic::EnforcedSpendLimitReachedError`.

**Extra case 2: status and type disagree.** The stub returns a 503 whose `error.type` is `overloaded_error`. Expect the "Any 5xx" row and not the 529 row, since the SDKs select by HTTP status and error code. A second assertion reads the type directly through `type()` in Java, `getType()` in PHP and `type` in Ruby. Should the plan grow to more languages, the accessor is `Type` in C#, `Type()` in Go and `error_type()` in Rust.